**Is the container parameter only on the beta client?**

*I was about to move my Go code to `client.Beta.Messages.New` just to set a code execution container. Is that necessary, and what type does the field take?*

Stay on `client.Messages.New`. The Anthropic Go SDK exposes `Container` on `anthropic.MessageNewParams` as a union, `anthropic.MessageCreateParamsContainerUnion`, and both of its variants are non-beta. `OfContainers` takes container parameters and loads Agent Skills. `OfString` passes back a plain container id when no skills are in use.

```go
// Load skills (a []anthropic.SkillParams)
Container: anthropic.MessageCreateParamsContainerUnion{
    OfContainers: &anthropic.ContainerParams{Skills: skills},
},

// Or pass back an id, with no skills
Container: anthropic.MessageCreateParamsContainerUnion{OfString: anthropic.String(id)},
```

When a later request reuses a container that has skills, `OfContainers` carries the id in its `ID` field.